**Q: `Issuers.Get(ctx, id)` fails to compile with too few arguments. Surely a get needs only the ID?**

For federation issuers it also needs a params struct. In the Anthropic Go SDK, the beta methods `Get`, `Update` and `Archive` on `client.Beta.Organization.Federation.Issuers` each take a context, a `federationIssuerID` string and their own params type:

- `Get` takes `anthropic.BetaOrganizationFederationIssuerGetParams` and sends GET /v1/organizations/federation_issuers/{federation_issuer_id}.
- `Update` takes `anthropic.BetaOrganizationFederationIssuerUpdateParams` and sends POST to that path.
- `Archive` takes `anthropic.BetaOrganizationFederationIssuerArchiveParams` and sends POST /v1/organizations/federation_issuers/{federation_issuer_id}/archive.

All three return `*anthropic.BetaFederationIssuer` and an error.

```go
// query: anthropic.BetaOrganizationFederationIssuerGetParams
issuer, err := client.Beta.Organization.Federation.Issuers.Get(ctx, federationIssuerID, query)
```